`effort`, the effort-level setting inside an agent's `model` object, isn't carried over when a Claude Managed Agents session overrides `model` through `agent_with_overrides`. The override replaces the whole `model` object for that session. With no `effort` in it, the session runs at the default effort level of the model it names. Choosing a specific level means setting `effort` inside the override's own `model` object, and a level that the model doesn't support returns a 400 error.